**Q: Some of our people can't reach their Claude seats through OneLogin. How do I tell whether our whole setup is wrong or just a few accounts?**

Count who is affected. For an Enterprise plan or Console organization using SCIM provisioning, the same email format mismatch across most or all provisioned people points to a systemic attribute mapping problem, and the correction belongs in the SCIM attribute mapping of your identity provider, OneLogin. One or two affected people suggests something particular to those accounts. In that case go to Users → [Affected User] → User Info and inspect Username and Email. A Username that isn't formatted as a valid email may mean SCIM is sending an invalid or non-matching value.